A hook or script that wants the images of a PDF's pages in Claude Code should get them during a limited window and not afterwards. The window lasts while the tool call runs and while the `PostToolUse` hooks it waits for run. This timing was set on December 3, 2026 by Claude Code 2.1.335, as a change to the Read tool's PDF page images.